**Both lists came back empty. So this Bundle has zero repo access, right?**

That conclusion doesn't follow. A Claude Tag Bundle gives Claude access to GitHub repositories where you attach it in Slack, and it keeps a write access list (`repositories`) and a read-only list (`read_only_repositories`). Even when both are empty, the Bundle can still hold GitHub access that the lists leave out. Access to a personal account's repositories is one example.

If your script reads a Bundle through the Claude Tag API, which is in beta and limited to Claude Enterprise organizations, two empty lists tell you only that nothing is listed. A check that marks such a Bundle as "grants no repository access" can give a wrong result.